`protected override async` is how Anthropic's TypeScript example driver for Claude's beta browser toolset declares its action members, `navigate`, `screenshot`, and `left_click`. Each returns a Promise. The `close` method is declared without `protected`:

```typescript
protected override async left_click(
  ctx: BetaToolsetCallContext,
  input: BetaBrowserLeftClickInput
): Promise<void> {
  await this.backend.click(input.target, input.tab_id);
}

override async close(): Promise<void> {
  await super.close();
  if (!this.backend.closed) {
    await this.backend.close();
  }
}
```

The Python version of the same driver is synchronous, with plain `def` methods and the `Anthropic()` client.